A developer on a podcast-transcript search tool wants to upgrade to Claude Fable 5.2. A colleague recalls that the company's Anthropic account was set up years ago so that no request data is kept, and asks whether the upgrade works with that setup.

If that arrangement is legacy zero data retention (Legacy ZDR), it needs attention before the switch. Claude Fable 5.2 and Claude Mythos 5.2 both require 30-day data retention. Neither model is available under Legacy ZDR unless Anthropic expressly authorizes it. Both are designated Covered Models, a category described at https://support.claude.com/en/articles/15425695. The developer should confirm which retention arrangement the account has. Under Legacy ZDR, the team needs that express authorization from Anthropic before it can use `claude-fable-5-2` or `claude-mythos-5-2`.